**Results from last month's Claude batch are gone**

*I created a batch about five weeks ago, got pulled onto another project, and now I can't download anything. I believed results stayed around until I fetched them. What happened?*

They passed the retention limit. Claude's Message Batches API stores request and response data for up to 29 days after batch creation, and after 29 days the results are no longer available for download. The count runs from the batch's `created_at` time, not from `ended_at`, when processing finished. Because a batch might take up to 24 hours to process, the time left for retrieval after completion can be shorter than the full 29 days. For future jobs, poll the batch status and retrieve the results soon after processing ends.